An on-call engineer, Rafael, gets reports that a Zoom meeting bot misbehaves on one deployment and not on another, and the two use different SDK releases. The bot treats every failure alike and records almost nothing, so he has little to investigate.

Two items in the resilient bot checklist for the Meeting SDK on Linux, from the partner-built Zoom plugin in anthropics/knowledge-work-plugins, address this. One advises parsing error codes so that the bot can adapt its behavior. The other advises logging everything, for debugging version-specific issues.

The same guide shows a returned code steering behavior when it tries resolutions from highest to lowest and stops at the first success:

```cpp
SDKError err = video_renderer->setRawDataResolution(res);
if (err == SDKERR_SUCCESS) {
    std::cout << "Using resolution: " << res << std::endl;
    break;
}
```